Complaints, CEU audits, consent agreements, hearing notices and self-reports are five kinds of situation a licensed professional may encounter with a state licensing board. Curated resources for cases like these can be surfaced by Claude using BoardWise, a plugin in the Claude marketplace. A professional who receives a hearing notice, for example, would get material that is educational and general in nature; the BoardWise listing says its responses are not legal advice.